**Q: I'm on Claude's Free plan. Since I have Artifacts, I should get the new Design, Slides, and Docs templates too, right?**

No, those are two different things with different availability. Claude Artifacts are on every plan, and that includes Free. The Design, Slides, and Docs templates, which Anthropic announced on September 16, 2026, are in beta on paid plans only. A Free user therefore has Artifacts but not those three templates. Among the paid plans, Pro, Max, Ultra, and Team have the templates switched on by default, and Enterprise has them off until an Owner turns each one on.